**Fonts and images vanish from a site preview**

Callum, a front-end developer on a third-party deployment of Claude Desktop, previewed his site in the Code tab. The page from his own machine loaded, but fonts from an outside host didn't, and a notice appeared.

For third-party deployments, v6.6395.0 (2026-11-17) made Code-tab preview pages follow `coworkEgressAllowedHosts`, a list of allowed hosts, while `builtinBrowserEnabled` is off, which is its default. The outcome depends on the list:

- With a list other than `*`, even an empty one, content from unlisted hosts stops loading and a notice says so.
- Loopback addresses always load, which explains why Callum's local page appeared.
- An unset list changes nothing.

His company had set a list that left out the font host. Callum asks his administrator to add that host to `coworkEgressAllowedHosts`.